A channel object in the example response of the beta Claude Tag List Slack Channels endpoint of the Claude API has seven fields: `id`, `type` (with the value `"slack_channel"`), `created_at`, `updated_at`, `slack`, `settings` and `sources`. The `slack` field contains `channel_id` and `workspace_id`. The `settings` and `sources` fields share six member names: `enabled`, `environment_id`, `guest_policy`, `instructions`, `model` and `reply_mode`. The example's `settings` value looks like this:

```json
"settings": {
  "enabled": true,
  "environment_id": "environment_id",
  "guest_policy": {
    "type": "allow"
  },
  "instructions": "instructions",
  "model": "model",
  "reply_mode": {
    "type": "automatic"
  }
}
```